**I'm sketching a state machine for custom tools in Managed Agents. After approval, does the call go straight to "complete"?**

Add one more state. When an `agent.custom_tool_use` event arrives with `"evaluated_permission": "ask"` in a Claude Managed Agents session (beta, `managed-agents-2026-04-01`), approving it only clears the pause. The custom tool is still yours to run, so the approved path needs two replies from your client.

First send the confirmation:

```json
{ "type": "user.tool_confirmation", "tool_use_id": "sevt_abc123", "result": "allow" }
```

Then execute the tool in your own code and send its output:

```json
{
  "type": "user.custom_tool_result",
  "custom_tool_use_id": "sevt_abc123",
  "content": [{ "type": "text", "text": "No linting errors found." }]
}
```

Both go in an `events` array POSTed to `/v1/sessions/$SESSION_ID/events`. Note the differing field names: `tool_use_id` for the confirmation, `custom_tool_use_id` for the result.